**Why do examples wrap `pushMessages()` in an emptiness check? Can I drop it and tidy up my PHP loop?**

Keep it. In the beta tool runner of Anthropic's PHP SDK, `pushMessages()` marks the conversation state as mutated, which is what you want on turns where Claude called a tool and you built the results by hand. When Claude made no tool call, the state should be left untouched so that the loop exits. The guard separates those two cases:

```php
if ($toolResults !== []) {
    $runner->pushMessages(
        ['role' => 'assistant', 'content' => $message->content],
        ['role' => 'user', 'content' => $toolResults],
    );
}
// No tool call: leave state untouched so the loop exits.
```

Reset `$toolResults = [];` at the top of each `foreach ($runner as $message)` iteration so the check reflects only the current turn.